**A 1M token context window as a beta in SDK version 0.1.58**

Agents running on Sonnet 4 or Sonnet 4.5 could use a context window of 1M tokens as a beta feature when release 0.1.58 of the TypeScript Claude Agent SDK shipped. The identifier for that beta was `'context-1m-2025-08-07'`. Developers turned it on through the option that the same release introduced for switching on beta features, named `betas`.